The Activity Feed of the Claude Compliance API has no record of tag changes on local sessions, which are the sessions that Claude Enterprise users run on their own machines. Tags are user-set labels such as a cost code. An integration that needs current tags should instead poll the local session list endpoint, `GET /v1/compliance/apps/sessions/local`, with the `updated_at.gte` filter, letting consecutive time windows overlap. Deduplicate the returned sessions on `id`.